Counting how many messages a person wrote in a Compliance API remote session transcript takes more than dropping the ones that have a `delivery` object (the record of how a message arrived). What remains can still include an app's posts made through that person's Slack account, as well as Claude's answers from the person's own session. Both can show up as `user` messages. These transcripts are available to Claude Enterprise organizations.